**A finished review on a full disk**

A full or read-only disk can stop the Claude Cookbook's `scheduled_review.py` (Python Claude Agent SDK) from storing its state after a review has otherwise finished. The run exits 1, yet its findings remain valid and the review needs no repeat. Repairing the disk is the only task. To learn how the next cycle will start, look for `SESSION-FILE-STALE`, which says the earlier session will be resumed, or `SESSION-FILE-CLEARED`, which says the baseline gets rebuilt from scratch. Either one follows the marker that reports this condition, `SESSION-STATE-NOT-SAVED`.